**SDK version and custom tool policies**

The SDK version matters when a custom tool in Claude Managed Agents (beta) is about to get a permission policy, the setting that controls which of its calls can run. Older tool runners can run calls that were denied, and so can older environment workers. Move to the latest SDK version first and set the policy afterward. Tool runners and environment workers in Python SDK 2.16.0, TypeScript SDK 1.16.0, Go SDK 2.17.0 and later versions handle each call's outcome for you, though your application still sends the confirmation for a call whose outcome is `ask`.